**Q: We're on Claude Haiku 5.5 with lots of long-running chats, and our move to Claude Sonnet 5.6 includes a new system prompt and updated tools. Can we apply those to the chats already in progress?**

Apply them to new conversations. On Claude Sonnet 5.6, the Messages API runs a prefix check on thinking blocks you send back: the system prompt, tools and earlier messages before each block must be unchanged, or the request returns a 400 error by default. The check also covers thinking blocks produced by Claude Haiku 5.5 and Claude Sonnet 5.5, so this advice holds for both starting models.

A running conversation that needs an edit, or already contains one, leaves two choices. Finish it on your current model, or drop the failing blocks using the `thinking-binding-controls-2026-08-01` beta header with `prefix_mismatch_behavior` set to `"drop_block"`.